**When a required value is missing**

Ana handles releases for a small web shop and is adapting a release script for a skill. It needs a target environment. Her habit is to have the script ask whenever someone forgets that value, and she wonders what it should do now that an agent is the caller.

Scripts in Agent Skills should accept all of their input via command-line flags, environment variables or stdin. Asking is not an option, because agents work in non-interactive shells and a prompt would hang indefinitely. A missing value should produce a clear error with guidance:

```
$ python scripts/deploy.py
Error: --env is required. Options: development, staging, production.
Usage: python scripts/deploy.py --env staging --tag v1.2.3
```

Ana's message now names the missing flag, lists the valid choices and shows a complete working command for the agent's next attempt.